Priya runs the platform for a market research firm. She wants her agent to open pages that its own searches turn up, but not to follow links found inside pages it has already opened. The agent is a Claude Managed Agents agent defined with the `anthropic_beta_agent` resource of the Anthropic Terraform provider, which is in public beta.

The setting she needs is `tools.agent_toolset_20260401.configs.web_fetch.url_sources.server_tool_results`. It decides which results from the `web_search` and `web_fetch` tools contribute URLs that may be fetched. It takes one of four options: `all`, which is the default, `none`, `only` or `except`. Any name in an `only` or `except` list must be "web_search" or "web_fetch".

```terraform
# under tools.agent_toolset_20260401.configs.web_fetch.url_sources
server_tool_results = {
  only = { tools = [{ name = "web_search" }] }
}
```

With this value, search results supply fetchable URLs and fetch results do not.